To show how a cloud Cowork session ended, a gym chain's developer downloads the whole conversation, sorts it by time in reverse and keeps the top five messages. Now and then, two neighboring messages swap places.

The Compliance API (Claude Enterprise only) can do the reversal itself. Its remote session messages endpoint returns oldest messages first by default, and `order=desc` puts the newest first:

```bash
curl --fail-with-body -sS -G \
  "https://api.anthropic.com/v1/compliance/apps/sessions/remote/cse_01WpQrStUvXyZaBcDeFgHjK6/messages" \
  -H "x-api-key: $ANTHROPIC_COMPLIANCE_ACCESS_KEY" \
  -H "anthropic-version: 2026-10-21" \
  --data-urlencode "order=desc" \
  --data-urlencode "limit=5"
```

The home-made sort caused the swaps. A message's `created_at` is a commit timestamp, so consecutive messages can share a value or be slightly inverted. Remove the sort and display the messages in the sequence that the API returns.